**Q: Skill folder in a Cowork plugin: only SKILL.md is mandatory, and the subfolders are extras. Correct?**

Correct. In the skill directory structure given by the create-cowork-plugin component schemas (Anthropic's anthropics/knowledge-work-plugins repository), `SKILL.md` is the file marked required, and it contains the skill's core knowledge. Three subdirectories hold supporting material: `references/` is for detailed docs loaded on demand, `examples/` is for working code examples, and `scripts/` is for utility scripts. The sample layout looks like this:

```
skill-name/
├── SKILL.md              # Core knowledge (required)
├── references/           # Detailed docs loaded on demand
│   ├── patterns.md
│   └── advanced.md
├── examples/             # Working code examples
│   └── sample-config.json
└── scripts/              # Utility scripts
    └── validate.sh
```